On Claude Opus 5, the Claude API setting below turns thinking off, but two situations reject it:

```
thinking: {"type": "disabled"}
```

It returns a 400 error when effort is `xhigh` or `max`, and also when combined with a per-message effort change, which alters the effort level mid-conversation. To avoid the error, omit the `thinking` field (`Thinking` in C# and Go) or send `thinking: {"type": "adaptive"}`.